Three fast tests help check a Zoom webhook endpoint: run a local test payload to verify the signature path, send a Zoom test event and see that it reaches the endpoint and gets logged, and read the logs for repeated non-200 responses, of which there should be none. The Zoom plugin's Webhooks 5-Minute Preflight Runbook, in Anthropic's knowledge-work-plugins repository, groups these under the name Quick Probes.